**Which types does the Claude API define for RBAC Groups in Claude Code managed settings, and what forms can a group's status take?**

The RBAC Groups resource for Claude Code managed settings in the beta Claude API defines two types. `BetaClaudeCodeRBACGroupManagedSettingsSummary` is an object type. `BetaClaudeCodeRBACGroupStatus` is a union type, meaning that a value is one of several alternative types, and it has three variants:

- `BetaClaudeCodeRBACGroupStatusActive`
- `BetaClaudeCodeRBACGroupStatusDeleted`
- `BetaClaudeCodeRBACGroupStatusUnknown`

Code that handles a `BetaClaudeCodeRBACGroupStatus` value therefore has the active, deleted and unknown variants to account for. Both types belong to the resource served under `/v1/organizations/claude_code/managed_settings/rbac_groups`.